`environment_not_found` and `slack_channel_set_up_environment_not_found` are HTTP 404 error codes from Set Up Slack Channel (`POST /v1/organizations/claude_tag/slack_channels`) in the beta Claude Tag API. Both mean that `settings.environment_id`, which selects the environment Claude's sessions run in, names no Environment within the organization's reach. The longer code adds that the request had already set the channel up by that point, and the channel then stays set up with every setting unset.